Lena is a plugin made by Extuitive and listed in the Claude marketplace at claude.com/marketplace/plugins/extuitive. Its listing calls it "the AI connector for performance marketers and creative strategists running paid social on Meta (Facebook and Instagram)." Three kinds of work are named for it: managing ad accounts, launching campaigns and understanding creative, meaning the images and videos used in ads. According to the listing, all three are handled from one conversation.